"Claude Models on Google Cloud", written without a parenthetical, is an umbrella name for two offerings: the Anthropic-managed one and the Google-managed one, which is Claude on Vertex AI. The short name does not say which platform is in use, and neither does plain "Google Cloud". The SDK client name, the request host or the IAM roles can settle it. If none of them does, ask the developer which offering they use.